At a hotel group, the booking website is written in PHP and the front-desk software in C#. Both call the Claude API, and both record only the word "declined" when Claude turns a request down, which tells nobody where the refusals come from.

Logging two values per refusal solves this: `stop_details.category` and `model`. Together they show which prompts and which models produce refusals. The category field is spelled differently across SDKs:

| SDK | Category field |
|---|---|
| PHP, Java | `stopDetails.category` |
| C#, Go | `StopDetails.Category` |

So the website logs `stopDetails.category` and the front-desk software logs `StopDetails.Category`, each alongside the model. The log should allow for a `null` category, which appears when a refusal maps to no named one.